**Q: I'm moving our big PDF to the Files API so we stop paying for its tokens on every call. Since we only send an ID now, input cost should drop to almost nothing, right?**

No. A Files API file ID makes each Claude API request smaller, but it doesn't make it cheaper. Your app sends a short ID in place of the PDF, yet the API still gives Claude the whole file for each request. The PDF therefore counts as input tokens every time, exactly as it would if you sent it without a file ID.

If you ask ten questions about one uploaded handbook, the handbook counts as input ten times. The benefits lie elsewhere: small requests reach the API faster and stay under the request size limit.